Not every model is necessarily open to the Anthropic organization behind Claude Models on Google Cloud (Anthropic managed). If a request names one that the organization cannot access, the developer has to switch the request to a different model. The signal differs from a missing Google IAM role, which is checked on a 403: lack of model access appears as a 404 with `not_found_error`.